**If I botch the ownership on the Linux managed settings file, Claude Desktop just falls back to the user's own settings, right?**

It doesn't fall back. When `/etc/claude-desktop/managed-settings.json` fails the ownership and permission checks in Claude Desktop on third-party (3P), the file is rejected and none of its settings are applied. The app nevertheless keeps treating the device as managed, and local settings are disabled too. The user is left with neither configuration.

That state lasts until you fix the file and relaunch the app. Confirm that the file and `/etc/claude-desktop` are both owned by root, aren't symlinks, and aren't group- or world-writable, and that the configured users can read the file.